**Q: What is Claude for Financial Advisors, in a couple of sentences?**

A: Claude for Financial Advisors is Anthropic's offering for financial advisory teams. Anthropic presents it under the line "Focus on financial advice, not admin" and says that Claude works across the systems an advisory team runs on, so that the advisors' time goes to clients. According to Anthropic, those systems include a firm's custodian, portfolio, planning and CRM (customer relationship management) systems, plus the tools that the team uses to communicate and sign. The stated aim is to move advisors' hours away from administrative work and toward giving advice.